**Q: I wrote a hookify rule with just a name, enabled, event and pattern. Since I matched a dangerous command, it will be blocked automatically, won't it?**

It won't. What a hookify rule does on a match is set by the optional `action` field, and leaving that field out gives you the default, `warn`. A `warn` rule shows its message but allows the operation to go ahead.

To stop the operation, add this to the frontmatter:

```yaml
action: block
```

The hookify plugin's writing-hookify-rules skill describes two effects for `block`, depending on the hook event: it prevents the operation for PreToolUse, and it stops the session for Stop events. The field has only these two values, `warn` and `block`.